Reading from Claude and writing to Claude use separate type families in the Go SDK, and in a manual tool loop the outgoing types are the ones with `Param` in the name. Blocks you inspect in a reply are `ContentBlockUnion`, while tool results you return are `anthropic.ContentBlockParamUnion`. Likewise a reply is a `Message`, whereas the slice you send as history holds `anthropic.MessageParam`. Crossing from the received side to the sent side needs no block-by-block copying, since the response has a method for it, `ToParam()`.

```go
messages = append(messages, resp.ToParam()) // Message -> MessageParam
```